**A phone session that ignores the laptop's setup**

Priya, a backend developer, spent a week tuning Claude Code on her laptop. On the train she started a task from the Claude mobile app, and Claude behaved as if none of that work existed.

What she started was a Claude Code cloud session. These are available on Pro, Max, Ultra and Team plans, and to Enterprise users whose seat includes Claude Code. Every cloud session begins from a fresh clone of the repository, so files that exist only on her laptop are absent.

To get her configuration into cloud sessions, Priya commits it to the repo, for example as `CLAUDE.md` and files under `.claude/rules/`. A few committed items still don't apply. In an Anthropic-hosted environment, for instance, the `allow` rules in `.claude/settings.json` aren't available.